**Q: How does TestChimp MCP know which parts of my app are undertested? I assume it pulls some kind of coverage data from my TestChimp account.**

Your assumption is correct. According to its Claude marketplace listing, TestChimp MCP gives Claude a full QA workflow for your repository, and it does so by connecting to your TestChimp project and reading coverage signals from it. The listing names three of those signals: scenario coverage, API contract coverage and TrueCoverage. TrueCoverage is the signal that comes from real user behaviour. The listing uses the word "including" before these three, so they are examples of the signals it reads. Where coverage is missing, TestChimp MCP writes or fixes Playwright tests.